**I audit changes to our telemetry destinations through Anthropic's Compliance API Activity Feed. Older entries show a full URL, but newer ones stop after the hostname. Is data getting truncated by a bug?**

It's an intentional change, made on December 16, 2026. The `platform_telemetry_destination_created` and `platform_telemetry_destination_updated` activities in the Compliance API Activity Feed now record just three parts of each destination URL: the scheme, the host, and the port if there is one. A new entry looks like `https://collector.example.com`. Activities recorded before the change keep the whole URL, which is why your history contains both forms. If your tooling matches these values against complete URLs, make it handle the shorter form too.